**`/claude-api customer-zdr-eligibility` in Claude Code**

`/claude-api customer-zdr-eligibility` is a Claude Code prompt that writes the code for checking which of your customers (end customers) are eligible for zero data retention (ZDR) on Claude Platform. Run `claude update` first. Then run the prompt in the repository that builds your requests:

```text
/claude-api customer-zdr-eligibility
```

Keep end-customer names and Anthropic's eligibility list out of Claude Code; don't paste either one into it.